Tomasz, a developer at a print shop, wrote a small MCP server that reads job tickets stored on the shop's workstations. His colleagues use Claude Desktop, and he wants to hand them something they can install on their own machines.

What he is describing is a desktop extension: a local MCP server, packaged as an `.mcpb` file, that a member installs in Claude Desktop. Because the server is local, it runs on the colleague's computer and can use files and tools there, which suits the ticket folders. If the shop has a Claude Team or Enterprise plan, its administrators can upload the `.mcpb` file so that members install it from the directory. When the organization's allowlist is on, members can't install any extension straight from an `.mcpb` file.